"So what exactly did you set up behind my back?" A florist asks this after hearing that her order tool will be reached through Zapier. She is picturing Zaps, Zapier's standing automations that run on their own. The build-connector skill in Anthropic's small-business plugin anticipates the reaction: owners hear "Zapier" and picture Zaps, so the skill tells Claude to say out loud which of the two Zapier modes a build uses.

One mode is a Zap. The other, the default, is on-demand actions, which Claude calls only when a skill runs. When the build is on-demand, as the florist's is, the skill's suggested wording is "no Zaps, nothing runs in the background, Zapier is just the pipe." Without that statement, the skill says, the owner will wonder what invisible machinery got installed.